# The Tool-Use Round Trip in the Claude API: A Calculator Example

A custom tool is a function in an application that Claude may ask to have run. The Claude Cookbook recipe "Using a calculator tool with Claude", published April 3, 2024, teaches the pattern in Python with arithmetic: the user asks a math question, the application's code does the computing, and Claude phrases its answer around the returned number.

Claude never executes the calculator itself. It issues a request, and the response's `stop_reason` announces it. When that field equals `"tool_use"`, a tool call is waiting. With any other stop reason, the recipe takes the first response as the finished answer.

Running the tool is the application's job. A small dispatcher looks at the tool name and routes the input to the matching Python function:

```python
def process_tool_call(tool_name, tool_input):
    if tool_name == "calculator":
        return calculate(tool_input["expression"])
```

Here `calculate` is the recipe's own arithmetic function, which takes an expression string and returns a result string. It relies on `eval()`, which the recipe calls bad practice and uses only for demonstration.

The output travels back in a message with the `user` role, wrapped in a `tool_result` block. Its `tool_use_id` repeats the `id` of the `tool_use` block in which Claude made the request:

```python
{
    "role": "user",
    "content": [
        {"type": "tool_result", "tool_use_id": tool_use.id, "content": tool_result}
    ],
}
```

Both branches end in the same place. Whether `response` is the first reply or the one that followed the tool result, the answer is the first content block that has a `text` attribute, or `None` if no block does:

```python
final_response = next(
    (block.text for block in response.content if hasattr(block, "text")),
    None,
)
```